A developer building an internal coding assistant on the Claude Agent SDK likes to see Claude's initial approach before letting it edit files freely. His workaround is to end the session and start a new one with looser approval settings every time he is satisfied.

There is no need to restart, because the permission mode can change during a streaming session and the new mode takes effect immediately. In Python, he calls `set_permission_mode()` on a `ClaudeSDKClient`:

```python
import asyncio
from claude_agent_sdk import ClaudeSDKClient, ClaudeAgentOptions


async def main():
    async with ClaudeSDKClient(
        options=ClaudeAgentOptions(permission_mode="default")
    ) as client:
        await client.query("Help me refactor this code")
        await client.set_permission_mode("acceptEdits")
        async for message in client.receive_response():
            if hasattr(message, "result"):
                print(message.result)


asyncio.run(main())
```

In TypeScript, he keeps the object returned by `query()` as `q` and calls `await q.setPermissionMode("acceptEdits")`. From then on, file edits and filesystem operations inside his working directories are approved automatically.